The Bundle of an on-call setup is off limits for attaching and detaching through the Claude Tag API. A Bundle is a named set of access that Claude uses in Slack channels or workspaces. The restriction has a second part: where the on-call setup manages a channel or workspace, the API can't change Bundle attachments in that place either. Both limits apply to the API's beta, which is available to Claude Enterprise organizations only.